For a team's admin page, a front-end developer is drawing colored badges that show where each ask for a higher spending cap stands, and she needs to know how many badges to design. The answer is three. In the Claude API's beta Spend Limit Increase Requests resource, the status of a spend limit increase request is defined as:

```
BetaSpendLimitIncreaseRequestStatus = "approved" or "denied" or "pending"
```

She maps `"approved"`, `"denied"` and `"pending"` to one badge each. The `"pending"` state also guides the rest of her interface, because the approve and deny endpoints act on pending requests. Those endpoints are `POST` calls to `/v1/organizations/spend_limit_increase_requests/{spend_limit_increase_request_id}/approve` and the matching path ending in `/deny`.